**Q: I'm new to the Claude Enterprise Admin API and my raw HTTP call to sign a member out returns 400. What are the usual causes?**

Check these cases for `POST /v1/organizations/users/{user_id}/sign_out`, which is in beta:

- **Missing beta value:** Each request needs the header `anthropic-beta: admin-user-sign-out-2026-10-08`. Without it you get a plain 400 whose message names the value.
- **Malformed ID:** The `id` in the path must start with `user_`. Anything else, such as an email address, gets a plain 400.
- **`organization_not_enrolled_in_beta`:** This error code means the endpoint isn't available to your organization.
- **`cannot_sign_out_primary_owner`:** The target is your primary owner.

The SDK and the `ant` CLI send the header for you.